A secondhand record shop's PHP catalog talks to outside services through hand-written HTTP calls. Before adding yet another one for Claude-written album blurbs, the shop's developer checks whether a ready-made library exists.

The Anthropic PHP SDK for the Claude API is the Composer package `anthropic-ai/sdk`. For a first call, it is installed together with Guzzle version 7 in one command:

```bash
composer require "anthropic-ai/sdk" "guzzlehttp/guzzle:^7"
```

The script then loads Composer's autoloader and imports three classes:

```php
<?php
require 'vendor/autoload.php';

use Anthropic\Client;
use Anthropic\Messages\Model;
use Anthropic\Messages\TextBlock;

$client = new Client();
```

`Client` sends the requests, `Model` holds constants such as `Model::CLAUDE_OPUS_5_6`, and `TextBlock` identifies the text parts of Claude's reply. No key appears in the constructor, since the SDK reads `ANTHROPIC_API_KEY` from the environment or, when that isn't set, uses an `ant auth login` sign-in.